The Internal use only terms, the Commercial Terms of Service and the Service Specific Terms are examples of agreements between a customer and Anthropic. Whichever agreement applies to your organization is the basis on which you can use Enterprise Frontier Safeguards, also written EFS. A team that plans to get customer-managed keys through EFS should know that EFS currently has beta status.